Productivity metrics in the Claude Code Analytics API describe the development work done with Claude Code. They count sessions, lines of code added, lines of code removed, commits created using Claude Code, and pull requests created using Claude Code. The numbers are aggregated by day for each actor (a user or an API key), and an organization retrieves them with Admin API credentials to analyze developer productivity.